`contact-research`, one of the skills in the Common Room plugin for Claude, looks up a person either by email or by name plus company. It returns the person's identity, CRM fields, scores, website visits, activity history, Spark analyses and conversation starters. If the person is not yet in Common Room, the skill finds them in Prospector using their name and company.